**Writing the requirements page for an open-source research agent**

An open-source research agent can be installed by people on any cloud, so its maintainer has to say which setups work. This agent depends on programmatic tool calling, where Claude's code calls search tools from a code execution container and passes only filtered results back to the model. The feature is limited to select Claude models, and each platform has its own list, so "use any Claude model" would be wrong.

The maintainer splits the requirements into two tiers.

**Tier 1: works on every supported platform.** The platforms are the Claude API, Claude Platform on AWS, Claude Models on Google Cloud (Anthropic managed), and Microsoft Foundry (hosted on Anthropic). Fifteen models are listed on all four:

- Claude Fable 5.2, Fable 5.1 and Fable 5
- Claude Opus 5.6, Opus 5.5, Opus 5, Opus 4.8, Opus 4.7, Opus 4.6 and Opus 4.5
- Claude Sonnet 5.6, Sonnet 5.5, Sonnet 5 and Sonnet 4.6
- Claude Haiku 5.5

The project's default model comes from this tier, so that one default suits every installer.

**Tier 2: depends on the platform.** Claude Mythos 5.2, Mythos 5.1 and Mythos 5 are listed on three platforms: the Claude API, the Anthropic-managed Google Cloud offering, and the hosted-on-Anthropic Foundry offering. Installers on Claude Platform on AWS are told to stay in Tier 1, since these models aren't listed for the feature there. Claude Mythos Preview is listed on the Claude API only.

A final line covers both tiers: the agent calls the Messages API with the code execution tool at `code_execution_20260120` or later, and it cannot be ported to Managed Agents while it relies on this feature, which is unavailable there.